The trade-study-report skill in Claude for Manufacturing tells Claude to run a sensitivity analysis on every trade study, never as an optional extra. A sensitivity analysis varies the criterion weights to see how the ranking responds. The report should show where the winner flips, which criterion the decision actually rests on, and whether some option never wins under any plausible weighting. The skill's reason is that "a recommendation with no sensitivity check is a spreadsheet, not a decision."